`requirement-citation.md`, a reference file of the ncr-writeup skill in Anthropic's Claude for Manufacturing plugin, singles out one error in nonconformance records: leaving out the requirement that the part failed to meet. The file calls this "the single most common way a nonconformance record is written badly." It argues that being strict on this point is worth it, because the citation is the first thing a quality manager reads in the report.